Why might a Claude API SDK skip the retry on a 500 response, when statuses of 500 and above are normally retried? The default list covers connection errors, timeouts, 408, 409, 429, and every status from 500 up, but it is only a fallback. A response can state the answer itself with a `true` or `false` value, and the SDK obeys it. That value arrives in the `x-should-retry` header. Go developers should also know that their SDK retries some create methods in fewer situations.